Schema tokens set the price when an agent sends every tool definition with every Claude API request. Anthropic watched this happen with its issue-triage agent on an earlier model: a run that began at $0.55 reached $1.02 by the time the catalog held 502 tools. A second configuration stayed flat at $0.56 whatever the catalog size. In that configuration the extra tools were marked `defer_loading` and found through tool search.